**What "provisional" and "indicative" mean in a latency report**

Two labels in the report of a measured Claude API latency search signal thinner evidence. A configuration that was not chosen and ran in just one pass is marked indicative. A chosen result that has not reached its required count of full eval passes is called provisional. That count is three, for every result and for the baseline, the current setup. Both the final re-run and any remove-each-change pass that ran the configuration go toward the three.